# Scenario: a new hostname on a Helm-installed MCP tunnel

A team on Claude Enterprise runs an MCP tunnel on Helm with its own certificates. Its server certificate lists only `docs.abc123.tunnel.anthropic.com`, and a second route, `wiki.abc123.tunnel.anthropic.com`, now needs coverage. Adding a hostname calls for a renewal, just as an approaching expiry date does, and the proxy loads the result with no restart.

The team issues a new `tls.crt` and `tls.key` from its certificate authority (CA), meeting the server certificate requirements. After an Owner confirms that the CA is active on the tunnel, an engineer runs the OpenSSL 3 check next to `ca.crt`, passing one of the routes' hostnames:

```bash
openssl verify -CAfile ca.crt -no-CApath -no-CAstore -x509_strict -purpose sslserver \
  -auth_level 2 -verify_hostname wiki.abc123.tunnel.anthropic.com tls.crt
openssl x509 -in tls.crt -noout -ext subjectAltName
[ "$(openssl x509 -in tls.crt -noout -pubkey)" = "$(openssl pkey -in tls.key -pubout)" ] && echo "key matches"
```

The output has `tls.crt: OK`, a `DNS:` entry for each of the two hostnames, and `key matches` without a passphrase prompt. A wildcard for the tunnel domain would also satisfy the hostname result. Any missing result would have meant comparing both certificates with the requirements and issuing a new server certificate.

From the directory with the new files, the engineer updates the `tunnel-tls` Secret, which `serverCertSecret` names:

```bash
kubectl -n mcp-tunnel create secret generic tunnel-tls \
  --from-file=tls.crt --from-file=tls.key --dry-run=client -o yaml |
  kubectl -n mcp-tunnel patch secret tunnel-tls --patch-file /dev/stdin
```

The files must reach every install of the tunnel. On each, the `mcp-proxy` log should show `TLS certificate reloaded` within 2 minutes. Pods in `Init` are deleted so that they restart, and the log check is skipped in that case.